**Contributing Claude Code sessions to improve Claude**

Some organizations want their coding work to help shape future versions of Claude while keeping control over their data. Anthropic gives eligible organizations a voluntary way to do this: they share their Claude Code sessions, and Anthropic may use them to improve its services, model training included. This arrangement is called the Development Partner Program. It is optional, and it is closed to accounts covered by a zero data retention agreement.